**How the Skill and plugin security scanning capability combines across roles**

The **Skill and plugin security scanning** capability in Claude Enterprise custom roles has to be present in only one of a member's roles. A member who holds three custom roles, with the capability on in just one, has their own skill and plugin uploads and edits scanned for signs of misuse. When none of the member's custom roles includes the capability, what that member uploads or edits for themselves isn't scanned. That gap extends to sharing: the skill or plugin stays unscanned for anyone the member shares it with.